**The risk named by the parametric check reference**

The parametric check reference, a file in the design-space-explore skill of Anthropic's Claude for Manufacturing plugin, states: "Many real production models are not properly parametric." A parametric CAD model is one built from dimensions that other geometry depends on. The reference says the shortfall is not an edge case to be handled gracefully. It ranks it as the single biggest practical risk in the skill and says it is worth taking at face value.